Turning on terminal login for developers takes one edit to the settings file of a self-hosted Claude Managed Agents server, followed by a restart of the servers. The administrator finds the identity provider's entry under `auth.issuers` and connects it to the native application already registered in that provider. Two lines make the connection:

```yaml
login_client_id: 0oa1b2c3d4e5f6g7h8i9
login_scopes: [openid, cma-server.access]
```

The values shown are examples. The field names to use are `login_client_id` and `login_scopes`.